**Where the Zoom plugin lists RTMS configuration variables**

A developer configuring Zoom RTMS has two kinds of environment variables to look up: the standard keys that go in a `.env` file, such as `ZOOM_CLIENT_ID`, and optional settings for tuning the connection, such as `RTMS_CONNECTION_TIMEOUT_MS`. The partner-built Zoom plugin, a Claude plugin for planning, building and debugging Zoom integrations, collects both kinds in one place. Its RTMS skill, published in anthropics/knowledge-work-plugins on GitHub, keeps them in the reference file `skills/rtms/references/environment-variables.md`.